**My laptop has an AWS CLI from a while back, and I'm a regular member of our Anthropic org. Good enough to apply as an EFS platform on Bedrock?**

Probably not on either count. To become an Enterprise Frontier Safeguards (EFS) platform on Amazon Bedrock, a company that offers EFS to the end customers it serves Claude to, you need AWS CLI 2.42.0 or later, so upgrade if yours is older. You also need the `ant` CLI signed in to your Anthropic organization as an Organization Admin, which a regular member isn't.

Even with both tools ready, there's a gate that software can't clear: applying isn't open to just anyone. Your Anthropic account team and your AWS account team have to give you permission to apply as a platform before you begin.